"No errors, so we're safe?" asks the lead on a beekeeping-records assistant that uses `claude-haiku-5-5`. The team tested whether their code edits content ahead of Claude's thinking blocks, which fails the Claude API's prefix check.

A clean run means no error and no `prefix_binding_mismatch` entry in `input_transformations`. It vouches only for the blocks that were checked, in the sessions that were run. Before trusting it, the team should rule out four situations in which the result is worthless:

- The session contained no thinking blocks. With adaptive thinking, `claude-haiku-5-5` can skip thinking on an easy prompt.
- Their code strips all thinking from the history.
- The model under test doesn't have preserved thinking.
- The requests lacked the beta header `thinking-binding-controls-2026-08-01`, and the model might let failing blocks through with no error.